Sending a `user.message` is the way to hand the agent a URL that came back in a custom tool's result, when the agent must retrieve it with web fetch. This applies to Claude Managed Agents sessions with async tools, a beta that uses the header `managed-agents-2026-04-01`. The step is needed because a URL inside a custom tool's result might not count as a URL that appeared in the session. One check comes before sending: confirm that the URL is one you expect.